Stacking latency levers on the Claude API isn't always possible. A conversation might benefit from skipping thinking, entirely or only up front, and also from spending more tokens on hard turns than on routine ones without losing the cached prefix. Those two goals can conflict, because the thinking-off settings may not combine with per-message effort, the feature that varies effort from one user turn to the next.